**Q: So far I've been eyeballing word counts to guess whether my prompts are small enough for Claude. Is there a proper check?**

Use the token counting API. It estimates how many tokens your messages use before you send them to Claude, so you can compare that estimate with the context window of the model you plan to call. Leave space for the answer, because the window holds the conversation history plus the new output Claude generates. The check helps you avoid both overflow outcomes on the Claude API: the 400 `invalid_request_error` ("prompt is too long") that any model returns when input alone is too big, and, on Claude 4.5 models and newer, a response stopped with `stop_reason: "model_context_window_exceeded"`.